**Exercise: find the defect in each response file fragment**

Each fragment comes from a Safety Case response file, the JSON answer that a team writes to its Case bucket under Enterprise Frontier Safeguards (beta). Assume that the Safety Case lists the category `cyber` and one message, `msg_01XFDUDYJgAACzvnptvVoYEL`.

```text
A  "schema_version": "1"
B  "submitted_at": "2026-11-25T16:02:10"
C  "reviewer": "night shift"
D  "verdicts": null
E  "policy_categories": ["looks suspicious"]
F  "determination": "violation", "determination": "no_violation"
G  "verdicts": [{"item_id": "msg_from_another_case", "determination": "no_violation"}]
```

**Answers**

- **A.** The value is a string, and only the number `1` is accepted.
- **B.** The time has no offset. An ISO 8601 time with an offset, such as a trailing `Z`, is what the field takes.
- **C.** The field is unknown. A file has `schema_version`, `case_id`, `submitted_at` and `determination`, can add `policy_categories` and `verdicts`, and holds nothing else.
- **D.** `verdicts` is optional but never `null`. A team that doesn't judge messages separately omits the key.
- **E.** Every category must be a value that a Safety Case can hold. Pick from the case's own `policy_categories` (`cyber` here), or use `other` if none fits.
- **F.** No key can appear twice.
- **G.** Each `item_id` in `verdicts` must belong to the Safety Case being answered, and it can be listed only once.

Three more defects don't show up in a fragment. A byte order mark at the start invalidates the file, and Windows PowerShell 5.1 adds one, so Anthropic treats such a file as no response. A file above 256 kB is invalid. So is a file that doesn't use the bucket's default encryption.